**`delivery.secret` in `events/subscribe`**

`delivery.secret` is a REQUIRED parameter of `events/subscribe`, the webhook registration method in SEP-3415, the Model Context Protocol Events extension (created 2026-10-05, Final). It holds the HMAC signing secret, which the client supplies and the server never generates. The value MUST be a Standard Webhooks symmetric secret: the literal prefix `whsec_` followed by the base64 encoding of 24 to 64 random bytes. Servers MUST reject anything else with `InvalidParams`.

```json
"delivery": {
  "mode": "webhook",
  "url": "https://proxy.example.com/hooks/client123",
  "secret": "whsec_<base64-of-24-to-64-random-bytes>"
}
```